The Microsoft Dataverse plugin for coding agents comes with specialized agent skills. Its listing says that these skills orchestrate every aspect of the Dataverse workflow, and names seven: schema authoring, record creation and updates (CRUD), bulk data import, advanced queries and analytics, solution lifecycle management, environment administration, and security and access controls. CRUD is the common shorthand for create, read, update and delete.